**Q: What will the customized file be called? I was hoping Claude could put our company name on it.**

The file takes the name of the original plugin directory. Anthropic's cowork-plugin-customizer skill, in the knowledge-work-plugins repository, tells Claude to use that directory name for the packaged `.plugin` file, so a plugin directory called `coder` produces `coder.plugin`. The skill also instructs Claude not to rename the plugin or its files during customization. Its work is limited to replacing placeholder values, such as `~~Jira` becoming `Asana`, and updating content. Your company's details go into the plugin's contents, while the plugin's name stays as it was.